# Briefing for a Product Lead: What Claude Tracing Asks of the Roadmap

**The request from engineering.** The team wants to enable OpenTelemetry tracing for its Claude features. Three points bear on the decision.

**Tooling.** The traces can be viewed in the observability platform the company already has. OpenTelemetry is a vendor-neutral standard, and most observability platforms support it. The Claude API and the Anthropic SDK label their spans (the individual steps of a traced request) with attributes from the GenAI semantic conventions. If the current platform supports those conventions, it can recognize Claude's spans with no extra setup, so engineering should confirm that support first.

**Attribution.** A Claude request does not have to be viewed in isolation. It can appear within the application's own traces, connected to the user or the feature that sent it. When someone asks whether a given request came from the onboarding flow or the help widget, the trace can answer.

**Maturity and model choice.** The feature's status is stable. Supported models span five families:

| Family | Model IDs |
| --- | --- |
| Fable | `claude-fable-5`, `claude-fable-5-1`, `claude-fable-5-2` |
| Mythos | `claude-mythos-preview`, `claude-mythos-5`, `claude-mythos-5-1`, `claude-mythos-5-2` |
| Opus | `claude-opus-4-5-20251101`, `claude-opus-4-6`, `claude-opus-4-7`, `claude-opus-4-8`, `claude-opus-5`, `claude-opus-5-5`, `claude-opus-5-6` |
| Sonnet | `claude-sonnet-4-6`, `claude-sonnet-5`, `claude-sonnet-5-5`, `claude-sonnet-5-6` |
| Haiku | `claude-haiku-4-5-20251001`, `claude-haiku-5-5` |

If the roadmap moves the help widget from `claude-sonnet-4-6` to `claude-sonnet-5-6`, both the old and the new model are on this list.